A craft brewery's office manager is taking over the job of inviting and managing colleagues in Claude Enterprise (claude.ai). The developer tries to promote her from a script by posting `membership_admin` as her new role, and the request comes back with 400.

That result is expected. Three roles are administrative: `owner`, `membership_admin` and `primary_owner`. The Admin API endpoint `POST /v1/organizations/users/{user_id}` can't assign them, and it can't change a member who already holds one. Both attempts return 400. Such members can't be removed through `DELETE /v1/organizations/users/{user_id}` either.

The promotion has to happen in claude.ai organization settings, where administrative roles are managed. For the script, the practical fix is to read each member's `role` first, skip anyone with an administrative value, and assign only `user` or `managed` to the rest.